A museum's audio-guide app is getting a members' area, and the developer would like visitors to enter with an account they already hold on Claude instead of making a new one. Her manager asks what the museum is agreeing to and how stable the feature is.

The feature is signing in with Claude, and it is a Beta Service, meaning prerelease software. It is provided under the museum's agreement with Anthropic, such as the Commercial Terms of Service (https://www.anthropic.com/legal/commercial-terms), and under the Service Specific Terms (https://www.anthropic.com/legal/service-specific-terms).

On stability, she should report two things. Endpoints, parameters, and behavior can change during the beta, so the login code she writes now may need revising. The service also might not be suitable for production use, which the museum should weigh before putting it in front of members.